A tool search outcome in the Claude Messages API is either a list of tool references or an error. The list is the `tool_references` array of a `tool_search_tool_search_result`. The error is a `tool_search_tool_result_error`, whose `error_code` is `execution_time_exceeded`, `too_many_requests`, `unavailable` or `invalid_tool_input`, and which may add an `error_message`. One of these objects goes in `content`, beside `tool_use_id` and an optional `cache_control`, in a block of type `tool_search_tool_result`.

```json
{
  "type": "tool_search_tool_result",
  "tool_use_id": "TOOL_USE_ID",
  "content": {"type": "tool_search_tool_search_result", "tool_references": []}
}
```